**Q: My manager wants a short list of ways to cut our Claude API spend before Friday's planning meeting. What belongs on it?**

Three strategies:

1. **Cache repeated context.** Prompt caching lets later requests reuse content such as a long system prompt at a much lower price. The first request pays full cost, and the cache read price depends on the model.
2. **Match the model to the task.** Use `claude-opus-5-6` ($4.00 input / $20.00 output per 1M tokens) as the default, `claude-sonnet-5-6` ($2.00 / $10.00) for high-volume production work, and `claude-haiku-5-5` ($0.10 / $0.50) only for simple, speed-critical tasks.
3. **Count tokens first.** In the Python SDK, `client.messages.count_tokens(...)` returns `input_tokens` before a request is sent, and multiplying that count by the model's input price gives a cost estimate.